**Q: My PHP app lets Claude call a couple of tools, and I only display the last response. Must I `foreach` through every message to reach it?**

No. The Claude PHP SDK's tool runner, a beta helper that executes Claude's tool calls and returns the results automatically, has `runUntilDone()`, which gives you the final message directly. Create the runner with `$client->beta->messages->toolRunner(...)` and the named arguments `maxTokens`, `messages`, `model` and `tools`. In this snippet, `$getWeather` and `$calculateSum` are `BetaRunnableTool` objects you've defined:

```php
use Anthropic\Client;
use Anthropic\Messages\Model;

$client = new Client();
$runner = $client->beta->messages->toolRunner(
    maxTokens: 1024,
    messages: [['role' => 'user', 'content' => "What's 15 + 27?"]],
    model: Model::CLAUDE_OPUS_5_6,
    tools: [$getWeather, $calculateSum],
);

$finalMessage = $runner->runUntilDone();
```

A `foreach` over `$runner` remains the way to see intermediate messages.